**Which sanity checks belong in code that reads raw leaves out of the Access Transparency log?**

Two rejections are required of a verifier that reads leaf entries from Anthropic's transparency log (beta), for example from an entry bundle. Refuse an entry whose leading version byte you don't know, and refuse a leaf whose `type` is neither `anthropic_access` nor `cmek_preserve`. New fields, new event types, and rule changes all ship under a new version byte, and existing leaves never re-hash. In Python, for a verifier that knows versions `0x01` and `0x02`:

```python
import json

def parse_leaf(entry: bytes) -> dict:
    if entry[0] not in (0x01, 0x02):
        raise ValueError("unknown leaf version")
    leaf = json.loads(entry[1:])
    if leaf["type"] not in ("anthropic_access", "cmek_preserve"):
        raise ValueError("unexpected leaf type")
    return leaf
```